Three specialized skills divide up serverless work on AWS for Claude: one for full-lifecycle development, one for deployment, and one for long-running multi-step applications. Their names are the AWS Lambda skill (the core skill), the AWS Serverless Deployment skill and the AWS Lambda Durable Functions skill. All three ship together in AWS Serverless, a plugin in the Claude plugin marketplace.